**Pydantic-generated schemas and `$defs`**

*My MCP server builds its tool schemas from Pydantic models, and nested models end up under `$defs`. It's valid JSON Schema, so I expect I can pass it straight into a Managed Agents custom tool declaration. Right?*

Valid JSON Schema isn't sufficient here. A custom tool's `input_schema` in Claude Managed Agents (beta) rejects reference keywords such as `$ref` wherever they appear, and schemas factored into `$defs` are pointed to by reference.

Inline them before you declare the tool: replace each reference with the schema it points to, so the definition sits directly where it's used. This applies to any generator that factors schemas into `$defs`, with Pydantic being one example. Tools whose schemas break none of the API's rules can be declared unchanged.